**Q: How do I record when a meeting started, when it ended and how it turned out in HubSpot?**

Use the HubSpot `meetings` object at `/crm/v3/objects/meetings`. The start and end go in `hs_meeting_start_time` and `hs_meeting_end_time`, and the result goes in `hs_meeting_outcome`. Three more properties complete the key set listed by the HubSpot CRM API reference in the `hubspot` plugin of `anthropics/claude-tag-plugins`: `hs_meeting_title`, `hs_meeting_body` and `hs_timestamp`. The `hs_timestamp` property is separate from the start and end times, and it is required when you create a meeting, as it is for HubSpot's other engagement types (calls, emails, notes and tasks). Its value is given as ISO-8601 or epoch milliseconds.